An internal cost dashboard at a game studio hard-codes one rule: reused prompt text costs a tenth of normal input. After the studio moves its character dialogue tool to Claude Opus 5.6, the dashboard overstates that cost.

The cause is that Claude prompt caching has no single read price. A cache read (hit), charged when a request retrieves stored prompt content, costs between 0.025x and 0.1x the base input price depending on the model:

| Models | Read multiplier |
| --- | --- |
| Claude Fable 5.2, Mythos 5.2, Fable 5.1, Mythos 5.1 | 0.025x |
| Claude Opus 5.6, Opus 5.5, Sonnet 5.6, Sonnet 5.5 | 0.05x |
| All other models | 0.1x |

The dashboard should look up the multiplier per model, using 0.05x for Claude Opus 5.6. A read has the same duration as the write before it, which is either 5 minutes or 1 hour.